**Q: We only need a handful of Zoom notifications and we already run HTTP infrastructure. I figure plain webhooks are fine and WebSockets aren't needed. Does that hold up?**

It does, going by the `setup-zoom-websockets` skill in the Zoom plugin for Claude. The skill recommends webhooks over WebSockets in three cases: when a simpler setup is preferred, when there is a small number of event notifications, and when HTTP infrastructure already exists. Your situation matches two of them.

A Zoom webhook is a one-time HTTP POST that Zoom sends to your endpoint for each event, and setup needs just an endpoint URL. The skill also notes that webhooks have higher latency than WebSockets and require endpoint validation and IP whitelisting.